After a move to a new data center, a farm-equipment rental firm pointed its agent server at a freshly built HashiCorp Vault. The booking agents then lost the tokens that they had used for months.

The firm runs self-hosted Claude Managed Agents with a `secret_store` section, which writes each new vault credential's secret to a secret manager and leaves only a reference in the database. Pointing `address` at another Vault means that the server no longer finds what it wrote earlier. The same happens if you remove the `secret_store` section or change `type`, `prefix`, `region`, `project`, `vault_url`, `mount`, or `namespace`. Those last two are optional HashiCorp Vault settings.

The server finds the earlier secrets again only when the old values come back, so the firm must restore the original `address`. Choose these settings once.